# Worked example: checking a model lineup against EFS support

A software company serves Claude to its customers and is approved to offer Enterprise Frontier Safeguards (EFS), under which eligible customers use supported models with their safety data in a bucket held by the company or the customer. Its product calls three models through the Messages API: Claude Opus 4.8, Claude Haiku 4.5 and Claude Fable 5.1. The question is which platforms cover all three for EFS customer traffic.

**Step 1: the API.** The Messages API is the sole API listed for this feature on any platform, so the product's calls match. Support is in beta.

**Step 2: Claude API and Claude Models on Google Cloud (Anthropic managed).** Their Opus coverage is Claude Opus 5.6, 5.5, 5, 4.8, 4.7, 4.6 and 4.5, which includes Opus 4.8. Haiku coverage is Claude Haiku 5.5 and Claude Haiku 4.5, so the second model passes. Claude Fable 5.1 is supported as well. Both platforms cover the lineup.

**Step 3: Claude Platform on AWS.** Its listing reads "All models", so it covers the lineup too.

**Step 4: Amazon Bedrock (bedrock-runtime).** Only Claude Fable 5.2, Claude Fable 5.1 and Claude Fable 5 are listed. Claude Fable 5.1 passes, but Claude Opus 4.8 and Claude Haiku 4.5 are absent.

**Step 5: Claude Models on Google Cloud (Google managed).** It names the same three Fable models, with the same outcome as Bedrock.

**Result.** Three of the five platforms cover the full lineup: the Claude API, the Anthropic managed Google Cloud variant and Claude Platform on AWS.